**What Claude's review findings can and cannot decide**

Claude's review findings, in the pull request (PR) review play of Anthropic's AI-native SDLC playbook, do not approve or block a PR on their own. Branch protection still requires approval from a code owner, and the tech lead sets this human threshold. The check run publishes severity counts as a machine-readable tally, and a platform engineer who wants to gate merges on findings can read that tally to do so.